**The Video SDK macOS Preflight Runbook: Purpose and Opening Checks**

The partner-built Zoom plugin for Claude, kept in Anthropic's knowledge-work-plugins GitHub repository, helps plan, build and debug Zoom integrations. Among its files is `skills/video-sdk/macos/RUNBOOK.md`, titled "Video SDK macOS 5-Minute Preflight Runbook." A preflight here is a short series of checks, and the file's instruction is to use it before deep debugging of a Zoom Video SDK integration on macOS.

The runbook is not the file through which the skill is entered. That role belongs to `SKILL.md`. The runbook calls itself an operational convention that is recommended, and it states that it is not a required skill file.

Its first check concerns the integration surface, meaning which Zoom SDK the app is built on. The developer confirms that the app is a Video SDK custom session flow for macOS and not a Meeting SDK integration. The developer then verifies that the user interface and application state are driven by session events rather than meeting semantics. Wrapper platforms carry one more obligation, because they require synchronization checks on the JS/native bridge, the link between JavaScript and native code.

The second check covers credentials and has three parts. The Video SDK app credentials, which are the SDK Key and Secret, are stored server-side. The session token is a JWT (JSON Web Token) generated by the backend. Finally, the session fields `sessionName`, `userName` and role type are resolved before the app joins the session.